An app like Claude Code and an MCP server need some means of passing messages back and forth. They can do it over standard input and output, or the app can connect to the server at a URL. These are MCP's two main options, named stdio and Streamable HTTP respectively. The general MCP word for this choice, how the messages travel between app and server, is the transport.